A junior analyst at an investment firm has started turning a folder of company filings into a searchable wiki and is staring at the notebook, unsure whether she needs to sit through the whole thing. She doesn't. In the knowledge-wiki quickstart (`managed-agents/knowledge-wiki` in the anthropics/claude-quickstarts repository), the wiki build happens in one long notebook cell called "Run the build". That cell prints each phase and each thread as it starts, so the output shows how far the run has got whenever she looks. The quickstart's setup skill, `skill.md`, tells Claude to advise the user to kick the cell off and check back later instead of watching it. For scale, the recorded run on the default `core` tier of 8 filings took 23 minutes.